A lab manager sets up a fresh Debian 12 machine with plenty of memory and tests it before installing Claude Desktop on third-party (3P), which is in beta on Linux. The terminal shows `Result: NOT SUPPORTED`, and he starts drafting a request for new hardware.

The result may have nothing to do with the hardware. The Claude Desktop readiness check, the standalone program that tests whether a device can run Claude's virtual machine, prints `Result: NOT SUPPORTED` on Linux until the QEMU and UEFI firmware packages are installed. Installing the app from Anthropic's repository brings those packages in by default:

```bash
apt install claude-desktop
```

Once the QEMU and UEFI firmware packages are present, he can run `./cowork-readiness-check` again, without `sudo`, from the folder that holds it. A device that is ready prints `Result: SUPPORTED`.